Samir has the `gcloud` command line on his laptop and a customer's key to register. His company uses Claude on Google Cloud (Anthropic managed), and he is unsure what belongs after the word `Bearer`.

For Create External Key, the endpoint that creates a KMS key config for the caller's organization, the Google Cloud example puts a Google access token there and fetches it inline:

```bash
curl https://claude.googleapis.com/v1/projects/$ANTHROPIC_GOOGLE_CLOUD_PROJECT/locations/global/claudeOrganization/invoke/v1/organizations/external_keys \
    -H 'Content-Type: application/json' \
    -H 'anthropic-version: 2026-10-21' \
    -H "Authorization: Bearer $(gcloud auth application-default print-access-token)" \
    -d '{
          "provider_config": {
            "kms_arn": "arn:aws:kms:us-east-1:111122223333:key/abcd1234-5678-90ab-cdef-000011112222",
            "type": "aws"
          },
          "user_profile_id": "uprof_01SDCCSbTxrXDpWc1phhtcfK"
        }'
```

The shell runs `gcloud auth application-default print-access-token` and substitutes its output into the header. `Content-Type` and `anthropic-version` are sent as well. Samir includes `user_profile_id`, the user profile representing his customer, because a customer's key must be bound at creation and the binding can't be changed later.